**Import into Claude Desktop on 3P is a one-time copy**

Import in Claude Desktop on third-party (3P), which brings claude.ai conversations and projects into the app, makes a one-time copy each time it runs. It does not keep the app in step with claude.ai afterward. A conversation started on claude.ai after the import will not show up in Claude Desktop, and neither will any other new activity there, unless the user imports again.